**The agent panel in Claude Code 2.1.359**

The agent panel in Claude Code began reporting why a background agent is held up in version 2.1.359, released January 5, 2027. It covers two cases: an agent that is waiting for a usage limit, and an agent that has been retrying for a minute. In either case the agent says so and says when it tries again.